Step 1 of the cold-call-prep skill, in the Law Student plugin of Anthropic's anthropics/claude-for-legal repository, is titled "Identify the reading + professor". It establishes four things: the case name and citation; the professor, because tone and focus vary by professor; the class or subject area; and where the case falls in the syllabus. For that last item the skill asks whether the case is the first on its topic, a narrowing case or a counterexample.